Lena builds internal tools for a language school, where teachers keep changing the times they can be booked. She needs to list those records in Zoom, add new ones, and edit or remove individual entries.

In the Zoom Scheduler API these calls fall under the availability tag, which has five operations according to the Scheduler reference of the Zoom plugin (a partner-built Claude plugin in anthropics/knowledge-work-plugins):

```
GET    /scheduler/availability                   list_availability
POST   /scheduler/availability                   insert_availability
GET    /scheduler/availability/{availabilityId}  get_availability
PATCH  /scheduler/availability/{availabilityId}  patch_availability
DELETE /scheduler/availability/{availabilityId}  delete_availability
```

The collection path handles listing and inserting. Reading, patching and deleting a single record use the path with `{availabilityId}`. Each path is appended to the base URL `https://api.zoom.us/v2`, and the reference says to confirm the exact scopes on each operation's API Hub page first.